**Q: My company moved us to Claude Team. A coworker at another firm says she can download her chats, but I see no export button anywhere. Is it a bug?**

More likely it's an organization setting. On Claude Team and Enterprise plans, members can export their own chats only after an owner enables "Allow members to export their own data" for the organization. Ask one of your owners whether that setting is on.

Once it is, go to Settings > Privacy in the web app or Claude Desktop and click "Export data". The mobile apps for iOS and Android can't run exports. If you happen to be the Primary Owner, the button won't appear in your personal settings, because that role exports the whole organization's data instead.